**"So this hook gave no verdict": what does it mean?**

*Claude Code refused a tool call and showed an error from my MCP hook saying the tool "answered without its text". Did my tool deny it?*

Your tool didn't decide anything. Its answer was too large for Claude Code to read, so the `mcp_tool` hook produced no verdict. The error says either that the tool "gave no answer that could be read, because a message from the server was too large" or that it "answered without its text, which happens when a result is too large". The consequence depends on the event. On `PreToolUse`, Claude Code refuses the tool call the hook was checking, which is what you saw. On other events, such as `UserPromptSubmit`, `PostToolUse`, and `Stop`, the error is non-blocking.